A researcher might come across an SQL injection or XSS flaw, a directory traversal or privilege escalation attack, a cross-site request forgery (CSRF) or a misconfiguration in Anthropic's information systems. These are technical vulnerabilities, and the Model Safety Bug Bounty Program is the wrong channel for them, since it covers only biological jailbreaks of the Constitutional Classifiers. The researcher should report such a finding under Anthropic's Responsible Disclosure Policy.